Escalating seemed like the obvious move. At a ferry-timetable app company, an engineer's sign-off on the security review in claude.ai was refused when she tried to save it with its note, so she sent the same text to the organization's Owner and asked him to submit it with his higher privileges.

His role will not get it through. The Security posture page can refuse to save an attestation because of its comment, and role does not affect these refusals. They apply to an **Owner** in the same way as to a member with **Can manage**, the custom-role setting that lets a non-Owner attest.

For the same reason, promoting the engineer or adding **Owner access** to her custom role would change nothing about this refusal. Since the cause lies in the comment, the comment is what she should examine before trying to save again.